**In review (plugin bundle status)**

**In review**, on a plugin bundle in the Claude directory's developer portal, means that an Anthropic reviewer is checking the listing. Anthropic is the one to act next. When the version was held, the status card under the plugin's name states the category it is held for. The reviewer's decision appears on the plugin's page.